A developer who wants an agentic coding session to execute on Anthropic-managed cloud infrastructure goes to claude.ai/code. The offering at that address is called Claude Code on the web, and the sessions it hosts are sessions of Claude Code, the agentic coding tool made by Anthropic. The two names are related but distinct: the shorter one refers to the tool itself, and "on the web" marks the cloud-hosted place where its sessions run.